A successful call to `GET /v1/memory_stores/{memory_store_id}` on the Claude API gives back a JSON object whose `type` reads `"memory_store"`. That value marks it as a Claude Managed Agents memory store, the workspace-scoped container in which agent memories are kept. The endpoint, Retrieve a Memory Store, is in beta, and the returned object's type name is `BetaManagedAgentsMemoryStore`.